Luis, a systems administrator at an architecture practice, is tidying the firm's approved network addresses for the Claude API. He trims the list to the ranges he recognizes and submits it from his workstation. The update is refused with HTTP status 400, and he cannot see what he got wrong.

The beta IP Allowlist API, which manages an organization's list of IP address ranges, returned:

```
error_code: "ip_allowlist_would_lock_out"
```

Two conditions together produce this error: the list is enforced, and the new list leaves out the address the request came from. Luis had trimmed away the range that his own workstation uses. The error's `details` object names that address in the string `current_ip`. He adds back a range covering it and sends the complete list again with `POST /v1/organizations/ip_allowlist`, which replaces the whole list in one atomic write.